**A cleanup filter worth removing**

Helper code that strips blank content before resending a conversation looks harmless, but it can discard something Claude Fable 5.2 should get back. When assistant turns are copied into the next Messages API request, the reasoning blocks must survive unmodified each time, even those with nothing in them. Exempt blocks of type `thinking` from any such filter, empty or not.